A bike-rental chain wants Claude to answer riders' questions about routes and returns. Its infrastructure engineer opens a planning sheet and adds a row for "servers that host the model," then wonders what size to request from AWS.

With Claude Platform on AWS, that row describes something Anthropic runs. The product is a commercial integration for access and billing through an AWS account. Anthropic operates the service, and Claude models run on Anthropic-managed infrastructure.

The engineer's planning belongs with the three things AWS supplies. The first is authentication, either by SigV4 (AWS request signing) or by API key. The second is access control based on AWS IAM, which governs who in the account may call Claude. The third is billing, which is integrated through AWS Marketplace. Amazon Bedrock is arranged differently, since AWS operates the inference stack there.